**Workplace shorthand in the productivity plugin**

The README of Anthropic's productivity plugin says that once memory is populated, Claude decodes a user's workplace shorthand with "No clarifying questions. No round trips." Its example expands a terse request into a full name and role, a report name and a specific deal:

```
You: ask todd to do the PSR for oracle

Claude: "Ask Todd Martinez (Finance lead) to prepare the Pipeline
         Status Report for the Oracle Systems deal ($2.3M, closing Q2)"
```